**Deleting the storage destination after a name clash**

The storage destination, your bucket's entry in the Claude Console, has to be deleted when its bucket name is taken during Enterprise Frontier Safeguards (EFS, beta) customer-owned storage setup. With CloudFormation, delete the failed stack too. Then connect a new destination under another name and, with Terraform, apply with the commands the dialog gives for it. If your own AWS account holds the bucket from an earlier Terraform apply, keep the name and restore the folder's state or run `terraform import`.